**`product_surface` can change over time**

`product_surface`, the product label on a Compliance API local session (a Claude Enterprise session on a user's machine), is taken from the session's most recent activity, so it can change. The API started recording `office_agents/google_docs`, `office_agents/google_sheets` and `office_agents/google_slides` on October 5, 2026. A session from a Claude add-in for Google whose latest activity fell on or before that date can show `office_agents`. It switches to the matching Google value if the user works in it again.